**Q: Our MCP server returns a big table of numbers as text, and people keep asking for something they can click on. Is there any way to show a real interface in the chat?**

Yes, MCP Apps do exactly this. They are interactive UI applications that render inside Model Context Protocol (MCP) hosts, the applications such as Claude Desktop where the conversation takes place. With MCP Apps, your server can return an interactive HTML interface, such as a data visualization, a form or a dashboard, and it appears directly in the chat. They exist for cases like yours, where a text response lets users read about the data but they need to interact with it.